**Reference: the twelve tools of CData Connect AI**

The Claude marketplace entry for CData Connect AI, a managed MCP (Model Context Protocol) platform, names twelve tools. A tool is an operation that the MCP server makes available to Claude. The marketplace page gives their names without parameters or descriptions, in this order:

```
getTables
getSchemas
getProcedures
getProcedureParameters
getPrimaryKeys
getIndexes
getImportedKeys
getExportedKeys
getColumns
getCatalogs
execData
queryData
```

Ten of the twelve names begin with `get`. Four of those refer to the layout of stored data: `getCatalogs`, `getSchemas`, `getTables` and `getColumns`. Three refer to keys: `getPrimaryKeys`, `getImportedKeys` and `getExportedKeys`. One, `getIndexes`, refers to indexes, and two refer to procedures: `getProcedures` and `getProcedureParameters`. The remaining pair, `execData` and `queryData`, end in `Data` instead.

These names sit beside two statements in the product's description. The first says that Connect AI lets Claude read, write, and act in real time on 350+ enterprise data sources, among them Salesforce, Snowflake and NetSuite, by way of one fully hosted remote MCP server. The second is the listing's claim that no other managed MCP platform is built with semantic intelligence that understands the metadata of a customer's data and the relationships across systems, a capability it presents as serving multi-source analysis.